During code review at a parcel-locker company, a reviewer flags a script that prunes the networks allowed to reach Claude. The author replies that the platform would surely refuse an edit that cut off the production servers.

It would not. On a write to the IP allowlist through the Claude Admin API (beta), the only lockout check is that the new list keeps the address from which the request is sent. Even that check runs only while the allowlist is on. A `POST /v1/organizations/ip_allowlist` sent from the office can therefore remove the production range and succeed, as long as the office address stays.

Undoing the edit isn't always possible either: a removed range that is over the allowlist limits can't be added back. The script should compare the new `ip_ranges` with the list that it read and have each removal confirmed before sending.